**Pull request comments: a provisioning script for a summarization service**

The script under review prepares a Google Cloud project so that a service account, `my-app`, can send messages through Claude Models on Google Cloud (Anthropic managed), the Anthropic-run Claude API that is reached through a Google Cloud project. The submitted grant was:

```bash
gcloud projects add-iam-policy-binding my-project-id \
  --member="serviceAccount:my-app@my-project-id.iam.gserviceaccount.com" \
  --role="roles/claude.viewer"
```

**Comment 1, blocking.** The role is one step too low. Three IAM roles are predefined, and each includes the one before it: `roles/claude.viewer`, `roles/claude.user` and `roles/claude.admin`. Sending messages starts at `roles/claude.user` (display name Claude User), which adds creating and changing workspace resources to the viewer permissions. The same role will cover the service if it later counts tokens or manages batches, files, skills or Claude Managed Agents resources. Please change the command to this:

```bash
gcloud projects add-iam-policy-binding my-project-id \
  --member="serviceAccount:my-app@my-project-id.iam.gserviceaccount.com" \
  --role="roles/claude.user"
```

**Comment 2, no change needed.** Binding at the project is right, because these roles are granted on the project.

**Comment 3, blocking.** The pull request description proposes a follow-up that strips every role grant not declared in this script. That would include grants the team never wrote. When `claude.googleapis.com` is enabled, a service agent is created for the project, and its role grants have to stay in place. If they are removed, Claude Models on Google Cloud (Anthropic managed) stops working in the project. Exclude the service agent from that follow-up.